**Device-bound sign-ins and the 18-hour limit**

A device-bound sign-in is a claude.ai sign-in that a browser such as Chrome has tied to a key on the computer through Device Bound Session Credentials (DBSC). Trusted Devices normally requires a sign-in no more than 18 hours old before a member interacts with a Claude Code Remote Control session. When claude.ai accepts the device-bound key, the member can keep working past 18 hours without confirming presence, provided the browser keeps proving it has the key. The key has a limit: it doesn't show who is using the computer.